**Q: New to this. What do I actually type to the Descript plugin in Claude?**

Write an ordinary request describing the result you want. Descript's plugin listing in the Claude marketplace suggests these four prompts:

- "Remove the ums and long pauses, then cut this to 3 minutes."
- "Find the three best moments in this interview and make vertical clips with captions."
- "Make a 30-second promo from my footage, with music and b-roll."
- "Add Spanish subtitles and export the SRT file."

Each one names a task and the desired output, and Underlord, Descript's AI editor, makes the edits in a Descript project.